The status page is green and reports that credentials are present, but every transcription call fails. A DevOps contractor who just deployed a webinar tool to a new server wants to know how both can be true.

The tool calls Zoom Scribe, Zoom's file transcription product. The partner-built Zoom plugin in anthropics/knowledge-work-plugins covers this case in its Scribe troubleshooting guide, "Common Drift and Breaks". The likely cause is an environment file containing literal placeholders, such as:

```
${ZOOM_API_KEY}
${ZOOM_API_SECRET}
```

These are unresolved shell placeholders and not real values, which is how a health check can report credentials that do not work. The guide's guardrail has two parts: treat credentials as present only if they are real values, and fail fast with a clear credential error before attempting Zoom calls. The contractor opens the environment file and tightens the health check accordingly.